**I heard the litigation-legal plugin won't run until you hook up a legal research database. True?**

Not true: the plugin works either way. The README for Anthropic's Litigation Counsel Plugin does advise connecting a research tool first, because the citation guardrails depend on one. If none is connected, every cite is tagged `[verify]`, meaning it should be checked against a primary source, and the reviewer note above each deliverable records that sources weren't verified. With a research tool such as CourtListener or Trellis connected, the plugin does more of the verification for you.